Use `mcp-tunnel-3` in place of `mcp-tunnel` in every step and command for the new install when replacing a Claude Enterprise MCP tunnel marked "This is a beta tunnel". The new install sits next to the old one, keeps its files in their own directory, and follows the Helm or Docker Compose setup through the test tool call. The name applies to the new install only. A removal command that names it, or that runs in its directory, acts on the new install and not on the old one.